Sofia has saved instructions for turning her meeting notes into a to-do table, but she wants a quick, dependable way to start them on demand instead of describing the job in full each time.

A Claude skill, a set of written instructions Claude opens when a job matches it, can have a trigger. A trigger is a slash command or a short phrase that runs the skill whenever she wants it. Adding one is optional. In the chat where she made the skill, Sofia can use the prompt from Claude Academy's AI Fluency for Scientists (beta) course:

```
Give this skill a short trigger, such as a slash command or a phrase, so that I can run it whenever I want. Tell me exactly what to type.
```

Claude then tells her the exact text to type to run the skill.